**Q: I'm new to running Claude Code on Amazon Bedrock. Our AWS person told me to use the flex tier. Where would I even set that?**

Set it with an environment variable named `ANTHROPIC_BEDROCK_SERVICE_TIER`. It selects the Amazon Bedrock service tier for Claude Code, and it takes one of three values: `default`, `flex`, or `priority`. For flex in the current terminal session on macOS, Linux, or WSL, run this:

```bash
export ANTHROPIC_BEDROCK_SERVICE_TIER="flex"
claude
```

If you want the tier to apply every time `claude` runs, put the variable under the `env` key in a settings file such as `~/.claude/settings.json`:

```json
{
  "env": {
    "ANTHROPIC_BEDROCK_SERVICE_TIER": "flex"
  }
}
```